`timeout_sec` is the deadline for `wait_for_idle`, the blocking tool in the Managed Agents MCP server (TypeScript) from anthropics/claude-quickstarts. A timer drops the stream at that point even if the session emits nothing. When an agent runs for minutes, such as on a big repo clone or many tool calls, the MCP client may time out the tool call first. One mitigation is to pass a smaller `timeout_sec` and loop, since `status: "timeout"` comes with `last_event_id`. The other is to have Claude poll:

```
get_session + list_events(after_id=...)
```